**Who sets the starting model across an organization's Slack**

Choosing the model that new Claude threads begin on for an entire organization is a task for an Owner. For a single workspace or a single channel, either an Owner or a Claude Tag admin can make the choice. The place to do it is the default model setting in Claude Tag admin settings, on Team and Enterprise plans.